Interface font, the Claude app setting for the interface's typeface, offers five options:

- Default
- Anthropic Sans
- System
- OpenDyslexic
- Atkinson Hyperlegible Next

You select one of them in Settings > Appearance, or in Settings > General when the older Settings layout is in use.